**Q: I have a pile of logos, fonts, and a brand guidelines document, but no idea how to write a design system. Can Claude build one for me in Claude Desktop on 3P?**

Yes. Claude Desktop on third-party (3P) has a skill for it, **draft-design-system**.

1. Collect your logos, fonts, guidelines, and any decks or code that represent the brand well in a single folder.
2. From the home screen, start a conversation and add the folder with **Project or folder**.
3. Type `/`, pick **draft-design-system**, and describe what you want, for example: "Draft a design system for Acme from the files in this folder."

Claude writes the result as a new folder and reports its assumptions and anything that's missing. Design systems require version 5.11492.0 or later.